`dcf`, whose letters match the initials of discounted cash flow, is a valuation skill in the Daloopa plugin for Claude. The Claude marketplace listing describes it as "Discounted cash flow valuation with sensitivity analysis." It is the last of the six skills named on the page, which presents the plugin as financial analysis skills powered by Daloopa's institutional-grade data.